Claude-powered artifacts, the AI-powered apps that interact with Claude through an API inside the Claude app, accept uploaded files. An update dated July 17, 2025, posted on Anthropic's article "Build and share AI-powered apps with Claude," reads: "Upload PDFs, images, and more into your artifact." The update names PDFs and images specifically without listing the other supported types.